Porting a Claude Messages API integration to Claude Managed Agents leaves one setting without a destination. The part of the request that chose the thinking mode has no counterpart in an agent, because Managed Agents handles the thinking configuration on its own. It applies adaptive thinking, or on Claude 4.5 models extended thinking with an unchangeable token budget. The setting that stays behind is the `thinking` field, shown here as it appears in a Messages API request:

```json
"thinking": {"type": "adaptive"}
```